**Decision guide: does the covered-model retention policy change anything for you?**

From June 9, 2026, Anthropic retains prompts and outputs for 30 days whenever a covered model is used, on any platform that offers one. Covered models are Mythos-class models plus future models of similar capability that Anthropic designates as covered. These questions show whether action is needed.

**1. Is the model a covered model?** If it is not, the current terms continue to apply.

**2. Are you on Claude Free, Pro, or Max?** These consumer plans are unaffected across the web, desktop, and mobile apps, including Claude.ai and Claude Code. Anthropic already retains inputs and outputs on those surfaces.

**3. Does your organization use zero data retention (ZDR)?** The change reaches only three groups:
- organizations with ZDR workspaces in Claude Console;
- organizations using Claude Code with ZDR in Claude Enterprise;
- organizations accessing Claude with ZDR through AWS Bedrock, Google Cloud Agent Platform, or Microsoft Foundry.

Any other organization sees no change and has nothing to configure. An organization in one of the three groups needs to set up retention in order to use covered models.

**4. On Claude Enterprise, which surface does the team use?** Claude chat and Cowork through Claude for Enterprise already run with standard retention, so new covered models arrive there as they become available. Claude Code with ZDR is different. Anthropic is releasing admin console controls that let the Primary Owner change the retention setting directly. If you would rather leave the production org alone for now, Anthropic can help set up a separate sandbox org.